Cookbook proposals are one of the issue types in the Claude Cookbooks issue guidelines, which welcome ideas for new cookbooks that demonstrate Claude's capabilities. The maintainers of anthropics/claude-cookbooks say they are looking for notebooks that showcase Claude API/SDK capabilities directly, practical and real-world use cases, clear educational value with problem-focused learning, and self-contained examples that users can run immediately.